Logging two values together, a message ID and your own identifier for the customer, is part of running an application on Claude Platform with one user profile for Enterprise Frontier Safeguards (EFS). Do this for each message. The pairing is needed because the value in the `anthropic-user-profile-id` header refers to the whole-application user profile, and that profile doesn't tell your customers apart.